Steno, a legal support services company, offered law firms centralized storage for all of their Steno transcripts as its first answer to the problem of scattered records. Anthropic's case study explains that firms not using Steno often store transcripts on attorneys' desktops or Google Drives. Locating one requires an email to colleagues, such as "Has anyone deposed this expert witness before?" After that, someone has to scour several individual transcripts for relevant information, and each might be hundreds of pages long.